**How do I feed a list of realistic queries into an MCP Inspector load test?**

*I've collected a few hundred argument sets and want the calls to work through them.*

Put them in an NDJSON file, one JSON object per line, and pass it with `--load-args-file`:

```json
{"query":"mcp"}
{"query":"run {{seq}}"}
```

```bash
mcp-inspector --cli <server> --method tools/call --tool-name search \
  --load --load-args-file args.ndjson --load-duration 30
```

Each call takes the next row in turn, and the rows cycle once the file runs out. Add `--load-args-random` to pick a random row instead. The row is merged over any `--tool-arg` and `--tool-args-json` arguments, and the row wins when both set the same key. Placeholders inside a row, such as `{{seq}}` for the call's number, are substituted too.